A release manager at a small studio keeps a spreadsheet of dependencies for a phone app and a companion Unity app, both using Zoom video. He would like to track a single version number for all of them and assumes they move together.

That assumption does not hold, according to the Unity versioning and compatibility reference in the video-sdk skill of the Zoom plugin for Claude, a partner-built plugin in the anthropics/knowledge-work-plugins repository. It states: "Unity wrapper versioning is independent from native Android/iOS/macOS SDK streams." The wrapper is the Zoom Video SDK package for Unity, and its numbering is separate from that of the native SDKs.

His spreadsheet therefore needs a separate row for the Unity wrapper. The reference's own figures show the separation: the wrapper release is `0.0.2-beta`, while the native package family is 2.5.0.